Looking up an unfamiliar company should not change a user's Common Room workspace, and according to the Common Room plugin's account-research skill it doesn't: a read from the out-of-workspace company data adds nothing there. That data also has no overlap with the workspace's own companies, since it contains only those the workspace lacks. Common Room calls it Prospector, and the skill, published in Anthropic's knowledge-work-plugins repository, sends Claude there when a workspace search finds no match.